**Turning a launch command into a Claude Code MCP server**

Suppose an MCP (Model Context Protocol) server's instructions say to run `npx -y <MCP_SERVER_PACKAGE>`, a `uvx` command, or a binary. A launch command like that means a local stdio process rather than a remote server. Claude Code would read `-y` as one of its own options unless the entire command follows a `--` separator. Required environment variables belong between the name and that separator, because a name placed directly after `--env` is read as another `KEY=value` pair and rejected. The finished `claude mcp add` line looks like this:

```bash
claude mcp add <name> --env <KEY>=<value> -- npx -y <MCP_SERVER_PACKAGE>
```